**Defining Claude Code subagents at launch with JSON**

To create a custom subagent on the fly, such as a code reviewer, you can describe it in JSON when starting Claude Code and hand that JSON to the `--agents` flag:

```bash
claude --agents '{"reviewer":{"description":"Reviews code","prompt":"You are a code reviewer"}}'
```

Keeping the definitions in a file is also possible under two conditions. The run must use `--print`, which answers a query non-interactively and exits, and the installed version must be v2.1.281 or newer. In that case `--agents` accepts the JSON file's path in place of the inline object.